**Retrieving one thread of a session on Amazon Bedrock**

When a client needs one specific thread instead of the list of a session's threads, the beta Managed Agents API for Amazon Bedrock serves it from a path that names both the session and the thread. The request is a `GET` with `session_id` and `thread_id` filled in:

```
GET /anthropic/v1/sessions/{session_id}/threads/{thread_id}
```

This operation is called Get Session Thread, the single-thread counterpart of List Session Threads, whose path stops at `/threads`.